A denial, in the Go SDK's beta tool runner (`BetaToolRunner`) for the Claude API, is an error returned from the approval gate in a tool's handler, before the work begins. The runner passes that error to Claude as a `tool_result` with `is_error: true`, and the work never runs. The runner's loop still needs a limit, so `MaxIterations` should remain set.